A freelance web developer is adding an upload box to a language school's site, where a teacher drops in one recording and gets text back. He needs to know which call to make and how big the recording may be.

Zoom AI Services Scribe offers fast mode for this, a synchronous transcription of one file:

```
POST /aiservices/scribe/transcribe
```

The formal fast-mode API limits are `100 MB` and `2 hours`, according to the `scribe` skill in the Zoom plugin for Claude. The skill attaches a warning to those numbers: hosted browser flows can still time out before the upstream response returns. A recording inside both limits can therefore still end in a timeout on the school's page. For hosted UIs, the skill prefers an async request/polling wrapper over holding the browser open for the full response.